The trust-and-safety rota at a fan-fiction writing platform needs updating, and the manager wants on-screen proof of who handles case review for the workspace that carries customer traffic.

Claude Platform shows this in the Claude Console. On the Workspaces page, the workspace's side panel has a field called **Case review by**. For a correctly set up Enterprise Frontier Safeguards (EFS) workspace, it reads **My organization** or **My organization (approved user profiles only)**.

That reading reflects what EFS changes. Turning it on turns off Anthropic Human Review, an Anthropic team's review of what safety monitoring finds. The effect is the same whether the workspace was just created or already existed. Customers who aren't eligible for EFS belong in a separate workspace with EFS off and Human Review on, created before the company serves them.